Three everyday questions about AI each have a matching piece in the AI Fluency collection on Claude Academy. People who share medical questions, money worries, or emails they are nervous to send, and wonder what the AI really knows, can open "What does AI know about me?" Doubt about an answer that sounds confident, looks organized, and may carry citations leads to "Can you trust what AI tells you?" Curiosity about the moment after sending a message, when the AI seems to be "thinking", is addressed by the video "What happens when you talk to AI?"